**Q: Honestly, I'm worn out from approving things in Claude Code all day. I was about to turn on `bypassPermissions` and be done with it. Is there a downside, and is there something in between?**

The downside is that most tool calls run unreviewed in `bypassPermissions` mode, so prompt injection or unintended actions can go unchecked. That mode belongs only in isolated containers and VMs.

For your situation, use auto mode instead. It gives you far fewer permission prompts while keeping background safety checks, because a classifier model reviews actions in your place. It suits long tasks and reducing prompt fatigue, which is the problem you describe.